**Q: First time trying this. What do I need to set up before Claude can tidy the files on my computer?**

Three steps get you started. Download Claude Desktop, the desktop app for Claude. Open it and start a new task there. When the app prompts you, grant access to your desktop or to the specific folder you want organized. Claude reaches your files through the desktop app while it is open, so leave it running during the job. After that, describe what you want sorted, and mention anything Claude should leave alone, such as the folder for a project you are in the middle of.